**Stolen credentials pass the perimeter rules for Claude Tag**

Someone who steals an identity's credentials can get through a VPC Service Controls perimeter when its ingress rules accept that identity from any network. Two rules that a Google Cloud identity connection in Claude Tag can need work this way: the rule allowing the federated identity to act as a service account, and the rule allowing calls to a Google API. For that reason, when the connection acts as a service account, don't create keys for that account.